**Q: I'm new to the Zoom Video SDK for Windows. Screen shares just start and stop, right? So two cases in my handler should cover it?**

No, there are four. The SDK reports screen share changes through the `onUserShareStatusChanged` callback, and the Windows screen share guide in the Zoom plugin for Claude (anthropics/knowledge-work-plugins) says an app should handle all four statuses. Besides starting and ending, a share can be temporarily paused and later resumed. You read the status with `getShareStatus()` on the `IZoomVideoSDKShareAction*` that the callback passes in, then switch on it:

```cpp
ZoomVideoSDKShareStatus status = pShareAction->getShareStatus();
switch (status) {
    case ZoomVideoSDKShareStatus_Start:   // New share started
    case ZoomVideoSDKShareStatus_Resume:  // Paused share resumed
    case ZoomVideoSDKShareStatus_Pause:   // Share temporarily paused
    case ZoomVideoSDKShareStatus_Stop:    // Share ended
}
```

Start and Stop mark the beginning and end of a share, while Pause and Resume happen in between.